Compaction at a token threshold, also called threshold compaction, lets the Claude API replace older conversation context with a summary once input tokens hit a set trigger. Its status is beta, and only select models support it. On data handling, it qualifies for zero data retention, subject to restrictions for Covered Models; the server-side compaction results are returned and round-tripped statelessly through the API response. It is not HIPAA eligible.